**How do I get Claude Code to split a job across lots of parallel agents?**

The feature you want is dynamic workflows, and Anthropic's changelog gives two ways to start using it. You can ask Claude to create a workflow, or you can turn on the `ultracode` setting in Claude Code. Either route is offered, so a direct request to Claude is an alternative to changing the setting.

In a dynamic workflow, Claude Code writes its own orchestration script, runs tens to hundreds of subagents in parallel in one session, and checks their results before you see anything. One condition applies: as announced on May 28, 2026, dynamic workflows were a research preview available on Max, Team, and Enterprise plans.